**Sharing reference memories without risking the originals**

Several agents need the same style guide from a memory store, and none of them should alter the stored text. In Claude Managed Agents self-hosted sandboxes (beta), the worker can guarantee that much by uploading nothing from the store's directory. The guarantee stops at the store: a shell command through `bash`, a custom tool or a sandbox-served MCP server may still change an agent's local copy. The attachment setting that gives this behavior is:

```text
access: "read_only"
```